**A `user` message that doesn't start anything new**

Tool results travel to the Claude API in a message with the `user` role, which can look like the start of a fresh exchange. For thinking with tool use it isn't one: the message extends work Claude already began. In a two-request weather lookup, the first request yields a `get_weather` call, and the second delivers "20°C, sunny" and yields "It's 20°C and sunny in Paris." Only that full response ends the unit, which is called one assistant turn.